Someone investigating failed requests on a self-hosted Claude Managed Agents server won't find the error messages of `4xx` and `5xx` responses in the log under the default settings. Those messages can be added, at a cost: they sometimes repeat a value from the client's request, and that value then ends up in the log too. The switch is `logging.errors` (`CMA_LOGGING__ERRORS`), which stays `false` until changed to `true`.